"What principal actually arrives?" is the question that the deploy-rollout triage reference in Anthropic's On-Call Kit tells responders to ask, and never "what did I configure?" A principal is the identity a receiver sees on a call. When the caller authenticates through a forwarding proxy, the receiver sees the proxy's service identity and not the originator's, so a grant that lists the originator results in 403 rejections. In the reference's words, "Identity through proxy chains is what the receiver's log says it is."